**Do I decode the JSON myself after extraction?**

*I assumed that after asking Claude for schema-shaped invoice data in Python, my next step would be to take the reply text and run it through a JSON decoder. Right?*

That step isn't needed when you use structured outputs through `client.messages.parse()` in the Anthropic Python SDK. Structured outputs make Claude's response follow your schema, and when you pass a Pydantic class as `output_format`, the parsed result is available at `response.parsed_output`.

```python
import anthropic
from pydantic import BaseModel


class Invoice(BaseModel):
    customer_name: str
    date: str


client = anthropic.Anthropic()
response = client.messages.parse(
    model="claude-opus-5-6",
    max_tokens=4096,
    output_format=Invoice,
    messages=[
        {"role": "user", "content": "Extract invoice data from: Customer: Acme Corp, Date: 2024-01-15"}
    ],
)

print(response.parsed_output)
```

The last line prints the extracted data.